**When my main model is overloaded, can a Claude Agent SDK session use a different one? And is it then stuck on the backup for the rest of the session?**

It can switch, and it isn't stuck. Name a backup model in `fallbackModel` (TypeScript) or `fallback_model` (Python). When the primary model is overloaded or unavailable, the session moves to that backup.

```python
options = ClaudeAgentOptions(
    model="claude-fable-5",
    fallback_model="claude-opus-5",
)
```

Here `claude-fable-5` is the primary and `claude-opus-5` is the backup. The primary gets retried at the start of each user turn, so once the outage passes, the session goes back to it. In TypeScript, avoid setting the fallback to the same value as `model`, because that throws an error at startup.